**How to sign in to Claude Code from WSL2, SSH or a container**

Claude Code's OAuth login sends you to a browser. In WSL2, SSH sessions and containers it can fail in two ways: no browser opens, or the browser signs you in and then reports a connection error for a `localhost` address. You can complete the login without repairing either problem, because the terminal shows a separate login URL above its paste prompt.

1. Copy that URL. At the interactive login prompt, press `c` or select the URL in the terminal. If you started with `claude auth login`, copy the URL that the command prints.
2. Open it in a browser on your local machine and sign in. The browser displays a code and does not return to `localhost`.
3. Paste the code at the terminal prompt that begins `Paste code here`.

**If the paste does nothing.** Your terminal's paste binding is probably not reaching the input field. Try the alternate paste shortcut, which in Windows Terminal is often right-click or Shift+Insert. Or switch to the following command, which takes the pasted code from standard input:

```bash
claude auth login
```

The same fallback works on native Windows and in any other terminal where the interactive prompt ignores a paste.

**For next time on WSL2.** If no browser opened, you can let Claude Code launch your Windows browser. Set the `BROWSER` environment variable to the browser's path before you start:

```bash
export BROWSER="/mnt/c/Program Files/Google/Chrome/Application/chrome.exe"
claude
```